**Order of checks in use-case-triage**

The `use-case-triage` skill in Anthropic's `privacy-legal` plugin (repository anthropics/claude-for-legal) first clarifies the processing activity if the description is vague. It then runs three checks in sequence. The house trigger check comes first, applying the privacy impact assessment (PIA) trigger criteria in the team's configuration. Next is the check for a mandatory data protection impact assessment (DPIA), run if GDPR is in the regulatory footprint. The privacy policy conflict check comes last.